**Q: Silent-failure watch in Fullstory for Claude: what is it?**

It is one of three scheduled tasks that the Fullstory connector's listing on the Claude marketplace suggests giving Claude as a standing job. In a silent-failure watch, Claude checks key flows every hour, looking for user frustration that occurred without a logged error, and it flags anything new. The job targets what the listing calls silent failures: problems users ran into that never threw an error, and that error logs, which only catch code exceptions, would therefore miss.